# Code review: a Claude Code wrapper script before a runner update

This review covers a Bash wrapper on a Claude Code self-hosted runner (public beta, Team and Enterprise plans). Sessions use an LLM gateway, and the wrapper passes an allowlist of variables to a separate Claude Code copy. The team is updating to v2.1.345 or later and preparing for auto mode's checks, which are moving to the server. Its repository settings define `HTTPS_PROXY` and `NODE_EXTRA_CA_CERTS`.

The revised excerpt omits the team's existing gateway variables:

```bash
allow=(PATH HOME
  CLAUDE_CODE_IGNORE_PERSISTED_TRUST
  CLAUDE_CODE_AUTO_MODE_SERVER
  HTTPS_PROXY NODE_EXTRA_CA_CERTS)
vars=()
for v in "${allow[@]}"; do
  [ -n "${!v+x}" ] && vars+=("$v=${!v}")
done
exec env -i "${vars[@]}" /opt/tools/claude "$@"
```

1. **Arguments: approved.** Claude Code and `git` wrappers should pass on every argument not blocked deliberately, which `"$@"` does.
2. **Allowlist: incomplete.** Wrappers normally pass every variable except your own secrets, but setups with your own API key or an LLM gateway keep the list. `CLAUDE_CODE_IGNORE_PERSISTED_TRUST` is present. Add the variables that the v2.1.339 and v2.1.341 entries name.
3. **Auto mode variables: approved.** A filtering wrapper needs `CLAUDE_CODE_AUTO_MODE_SERVER` and any connection variables copied from repositories.
4. **Runner environment: action needed.** After the move, auto mode can't use connection settings that come only from a repository's Claude Code settings. Set the trusted proxy and certificate variables on the runner, where they apply to every repository. Trusted Amazon Bedrock or Google Cloud settings also need setting on the runner. Don't set `ANTHROPIC_BASE_URL` there, because the runner overwrites it.
5. **Separate binary: action needed.** Update `/opt/tools/claude` as well. Whenever `--exec-path` or a `command` hook starts a binary other than the runner's own, sessions run that binary's version, so it must be updated with the runner.